Mark Greatrex, president of Cox Communications, said in a June 25, 2026 Q&A with Anthropic that he wanted to crack the revenue side of AI. His expectation was that "70 to 80% of the value will come through effectiveness, not efficiency." He reasoned that Cox sells high-margin services, so if it can drive volume and revenue growth, that will dwarf any cost savings. Greatrex said he was looking for demand generation and sales conversion.